Nadia lets her coding agent tidy up build folders with little supervision. Her worry is a cleanup line that deletes whatever a shell variable points to, when nobody can tell what that variable holds. She also doesn't want the agent altering the record of its own session.

Auto mode in Claude Code, the mode that relies on a permission classifier, gained safeguards for both cases in version 2.1.205 (July 8, 2026). That release added an auto mode rule that blocks tampering with session transcript files. It also improved auto mode to ask before running `rm -rf` on a variable it can't resolve from context.

A command like this one brings up a question for Nadia when the variable's value can't be worked out from context:

```
rm -rf "$BUILD_DIR"
```

She needs Claude Code 2.1.205 or later for both behaviors.